To send a directory of recipe-costing instructions to Claude Platform, a bakery chain's developer began writing a loop that opens each file and assembles the upload by hand.

The Python SDK has a helper for this. `files_from_dir`, imported from `anthropic.lib`, takes a local directory name, and its result goes to `client.skills.create`. The directory must be a custom skill: a `SKILL.md` file plus any supporting files.

```python
import anthropic
from anthropic.lib import files_from_dir

client = anthropic.Anthropic()

skill = client.skills.create(
    files=files_from_dir("example_skill"),
)

print(skill.id)
print(skill.latest_version_id)
```

The returned object exposes `skill.id`, the `skill_*` identifier used to attach the skill to an agent in Claude Managed Agents (beta, header `managed-agents-2026-04-01`), and `skill.latest_version_id`, which identifies the latest version. Agents on Amazon Bedrock get skills from folders, without the Skills API.